The hookify README's troubleshooting entry "Rule not triggering" gives five points for a rule that fails to fire in this hook-building plugin:

1. Check that the rule file exists in the `.claude/` directory of the project root, not the plugin directory.
2. Verify `enabled: true` in the frontmatter.
3. Test the regex pattern separately.
4. Keep in mind that rules should work immediately, with no restart needed.
5. Run `/hookify:list` to see whether the rule is loaded.